**The Java examples for Claude Managed Agents create the agent right in the code, so I figured that's the production pattern too. A reviewer flagged my pull request for copying it. Who's right?**

Your reviewer is. In-code creation with `client.beta().agents().create()` is meant for cases where you must provision an agent programmatically. The recommended route is to define agents as version-controlled files and sync them with `ant apply`, an Anthropic CLI command.

If you do need the Anthropic Java SDK to create the agent, placement matters: in production the call belongs in setup and stays out of the request path, the code that runs for each incoming request. Agents are persistent, so setup creates one and stores its ID, and request handling passes that ID to `client.beta().sessions().create`.